**Amazon and Anthropic's strategic collaboration**

Amazon and Anthropic have a strategic collaboration. The Claude Help Center covers it in an article titled "How do I learn more about Amazon and Anthropic's strategic collaboration?", which is dated March 16, 2026 and belongs to the Amazon Bedrock collection. That article does not describe the collaboration. Its body is a single sentence with a link to a press release, where readers are told they can learn more.